# Comparison: Claude Code's `/goal` and a custom harness from cwc-long-running-agents

A generator/evaluator loop pairs an agent that does the work with a checker that decides whether the work is finished. Claude Code has one built in, and the anthropics/cwc-long-running-agents repository shows how to build one from parts. The repository ships the same underlying primitives as `/goal`, written as short, readable hooks and a subagent, so that developers can see each mechanism and tune a harness to their own project.

| | In-product | Custom harness from the repository |
|---|---|---|
| What runs the loop | `/goal` | the repository's primitives plus a loop the developer writes |
| Who judges "done" | a separate fast model checking the user's condition | the developer's `agents/evaluator.md` with the developer's prompt |
| Where it works | interactive Claude Code, `-p`, Remote Control | Claude Code, headless, or the Agent SDK |

With `/goal`, the user sets a completion condition, and the separate fast model checks it after every turn until it is met. This loop comes out of the box.

The custom side puts judgment in a subagent that the repository calls the fresh-context evaluator. It has no Write/Edit tools, and it grades from a context window that never saw the build. No hook enforces this step, because the developer is the one who invokes the evaluator. For Agent SDK users, the listed equivalent is the `evaluator_optimizer.ipynb` notebook in the claude-cookbooks repo.

The README does not pick one approach over the other. It recommends trying the in-product features and a custom harness alike to see which fits the workflow.